# Postmortem: the yes-or-no classifier that returned nothing

**Summary.** A team used the Claude Messages API to label support tickets "yes" or "no". Since the answer is one word, they set `max_tokens`, the cap on a single response's length, to a very small number. On a model that thinks by default, responses came back with no text.

**Cause.** Thinking counts toward `max_tokens`, and many Claude models think without being asked to. The cap was consumed during thinking, so the response ended before the label was written.

**Why the small cap seemed reasonable.** The team held two mistaken beliefs.

- They believed a large cap costs more. Billing covers the tokens the model generates, so headroom that goes unused is not charged.
- They believed a small cap would push the model to be brief. The model is not shown `max_tokens`, so it does not ration its output to fit. The responses that needed more room were discarded, and their tokens were still billed.

Their concern about output cost was sound. On Claude Haiku 5.5, Claude Sonnet 5.5, Claude Opus 5.5, Claude Fable 5.2, and Claude Fable 5.1, an output token is priced at five times an input token. In an agent loop the cost compounds, because whatever the model writes is sent back as input on each later turn.

**Actions.**

1. Raise `max_tokens` so there is space for thinking, even though the visible answer is one word.
2. Lower effort, the parameter that governs how much the model thinks, calls tools, and verifies its work. The model can see effort, and a lower level usually generates fewer tokens.
3. State in the prompt that a short answer is wanted.